After running `/clear` in Claude Code, you may be asked again to agree to usage-credits billing even though you agreed earlier. That is expected, because the agreement lasts for a single conversation, and `/clear` begins a new one. The next paid review in any new conversation brings the prompt back. This once-per-conversation prompt is the billing confirmation for ultrareview, the cloud review in research preview that `/code-review ultra` launches.